**`!` negation and wholly blocked directories in Claude Code**

The `!` negation in a Claude Code deny or ask permission rule carves matching paths out of earlier rules, with one limit on directories: it can't reopen a file inside a directory that a rule blocks as a whole. Consider these deny rules:

```text
Read(secrets/**)
Read(!secrets/public/**)
```

Claude Code blocks `secrets/public` together with everything else in `secrets`. The first rule covers the whole directory, so the second one restores no access beneath it.